Nadia runs IT for a small logistics firm and has inherited a spreadsheet of API key IDs from a colleague who left. For each row she wants to know what the key is called and whether it is still in use, and she would like a script to fill in those columns.

Anthropic's Admin API has an endpoint for this, Retrieve API Key. Given the ID of one key, it returns information about that single API key in her organization, and the example response includes the key's name and status. Her script calls `GET /v1/organizations/api_keys/{api_key_id}` once per row.

Two conditions apply. The request must be authenticated with an Admin API key, since the endpoint requires one. The response also never contains the key's secret value, so her spreadsheet gains descriptive details about each key but no usable credentials.